Pinning a Claude Managed Agents session with `{type: "agent", id, version: N}` requires knowing N, the agent's version number. The simplest time to capture it is when the agent is written: save it next to the `agent_id` from the response. Both write calls, `agents.create()` and `agents.update()`, include it as `version`. If it wasn't saved and the newest number is the one needed, read `.version` from `GET /v1/agents/{id}`.